Mei is wiring Claude Sonnet 4.6 into a tool that operates a hotel's booking software, and she needs to know how large a screenshot she can send before it gets shrunk behind her back. Anthropic's May 2026 computer use guide gives two API limits for the Claude 4.6 family, which includes Opus 4.6, Sonnet 4.6 and Haiku 4.5. The long edge, meaning the longer of width and height, can be at most 1568 pixels, and the whole image can hold at most 1.15 megapixels. Breaking either limit is enough to trigger internal downscaling. A 1500x1000 screenshot passes the edge test but holds 1.5 megapixels, so it would still be downscaled. Mei should check both numbers and resize each screenshot to satisfy them before sending it.